A reply from the Claude API may contain both written text and requests to call a tool, and Go code has to tell them apart. With the Anthropic Go SDK, each entry in `message.Content` is converted to its specific variant and handled in a type switch. The conversion is done by `.AsAny()`:

```go
for _, block := range message.Content {
	switch block := block.AsAny().(type) {
	case anthropic.TextBlock:
		println(block.Text)
	case anthropic.ToolUseBlock:
		println(block.Name)
	}
}
```

If only text matters, the assertion `block.AsAny().(anthropic.TextBlock)` with an `ok` check is enough.